A research librarian's developer wants an agent that searches academic papers and follows who cites whom. The closest example he has found is about bank fraud, and he wonders whether any of it carries over.

It does: the four Python retrieval builders in the Claude Cookbook's MongoDB Atlas example for Claude Managed Agents are generic aggregation pipelines meant to be lifted. For vector search, he embeds his text with any model and points `build_vector_pipeline` at his own field. For full-text search, he sets the searchable paths. For hybrid search, he tunes the input weights of `$rankFusion` (MongoDB 8.0+) to bias semantic versus lexical ranking; both pipelines have weight 1 unless he adds the following, with `w` standing for each chosen weight:

```python
"combination": {"weights": {"vector": w, "lexical": w}}
```

For graph traversal, he changes `connectFromField` and `connectToField` in `$graphLookup` to his relationship. Citations work, as do org charts or supply chains.